After a week of building a floor-plan viewer that renders inside Claude, a developer has two notes: a behavior that looks like a bug, and an idea for an improvement. She has been collecting them in a personal file because she didn't know who would read them.

Her viewer is an MCP App, interactive UI that an MCP server renders inside a Claude conversation, and feedback on MCP Apps has two channels. She can email mcp-apps@anthropic.com, or she can open an issue on the modelcontextprotocol/ext-apps repository on GitHub at `https://github.com/modelcontextprotocol/ext-apps/issues`. Either one is for reporting a problem or suggesting a change. For an app that doesn't render, the Troubleshoot MCP Apps page also offers developer tools and fixes.